Several rounds of rework are better than years spent on the wrong project, according to the problem selection workflow in Anthropic's Bio-Research plugin. A researcher whose idea needs large changes is told first to pause and recognize that the process caught a problem. Next comes a return to whichever skill is indicated, most often Skill 1 or 2 (ideation or risk assessment), carrying earlier lessons along and not starting over. A second pass of the revised idea through the workflow goes faster. These steps are the major revision branch of the iteration protocol in the scientific-problem-selection Meta-Framework.